**Worked example: sorting one maker's changes to claude-desktop-buddy**

Suppose a maker flashes the firmware from Anthropic's GitHub repository anthropics/claude-desktop-buddy onto an M5StickC Plus. The firmware runs a desk pet that communicates with Claude over BLE (Bluetooth Low Energy), using the protocol described in `REFERENCE.md`. The repository's CONTRIBUTING.md says the project is not actively maintained and exists as a reference implementation, a worked example of a single device that speaks this protocol. The maker ends up with several changes and has to decide where each belongs.

*A fix for a crash on boot.* This one can go to the original repository. The maintainers take fixes for bugs that keep the reference from working as a reference, and they name three cases: it doesn't pair, it doesn't render, or it crashes on boot.

*A clearer passage for `REFERENCE.md`.* This also qualifies. Corrections to that file are the other kind of contribution the maintainers list, provided the protocol docs are wrong or unclear.

*An e-ink panel in place of the ASCII pets.* This belongs in a fork, the maker's own copy of the repository. CONTRIBUTING.md suggests exactly this swap as a way to customize a fork.

*A version for the Pi Pico W, in a 3D-printed shell.* Both ideas appear among the same suggestions for a fork: trading the M5Stick for a Pi Pico W, and enclosing the device in a printed shell.

*A stripped-down build.* The last suggestion in CONTRIBUTING.md covers this: rip out everything but `ble_bridge.cpp` and the JSON parser. It is again work for the fork.